The message `AttributeError: 'Beta' object has no attribute 'prompt_caching'` in Python typically points to an upgraded SDK or an outdated code example for the Claude API. The failing code still reaches prompt caching, the feature that reuses prompt prefixes, through a beta path. Since the feature is available on `client.messages` without that prefix, deleting `beta.prompt_caching` from the call resolves it.

```python
# Fails
client.beta.prompt_caching.messages.create(**params)

# Works
client.messages.create(**params)
```